**Q: Hi! My organization is in the Evaluation tier and I'd love to try fast mode on Claude Fable 5.2. What do I have to do first?**

Your organization has to move to the Start, Build or Scale usage tier. Organizations in the Evaluation tier can use fast mode with Claude Fable 5.2, Claude Mythos 5.2 and Claude Opus 5.5 only after that move.

Once you're in one of those three tiers, there is no access request to file for these models. Each comes with a default fast mode rate limit that applies in Start, Build and Scale. Fast mode is the premium-priced option for up to 2.5x higher output tokens per second, and on the Messages API you opt in with `speed: "fast"`. The Rate limits page in the Claude Console shows your fast mode limits.